`billing:attribution offline_access` is the scope string to request when a customer who approved only the deprecated `org:billing_attribution` needs their own tokens in Claude Platform Linked billing (beta). Two preparations in the Claude Console come before the request:

1. Open the app's **Permissions** tab, turn on `billing:attribution` under **Billing**, and turn on **Offline access**.
2. Confirm that the app has a default workspace, where requests with a customer's own access token run.
3. Have the customer approve again with the new scopes.

For a few minutes after a scope change, `auth.claude.com` can answer `invalid_scope`; wait and resend.